**What token numbers can I pull from the Managed Agents session list on Bedrock? I'd like a quick usage table.**

Two numbers per session: `input_tokens` and `output_tokens`. Those are the only fields that the beta List Sessions (Amazon Bedrock) endpoint returns in a session's `usage` object. The reference example shows a session with both at zero:

```json
"usage": {
  "input_tokens": 0,
  "output_tokens": 0
}
```

The counts are cumulative for the session. `input_tokens` is the total input tokens consumed across all turns, and `output_tokens` is the total output tokens generated across all turns. Both are optional int64 numbers, and `usage` itself can be null, so have your table handle empty cells for either column.